Break reminders and quiet hours are two optional controls in Claude's settings, in beta on the Free, Pro, Max, and Ultra plans. A person enables them to put personal boundaries around time spent with Claude. A break reminder nudges after a chosen amount of daily use, and quiet hours add light friction during windows reserved for something else. Neither control is a hard lock, so the person can always continue past it.